At a furniture retailer, the certificate authority (CA) of the Claude Enterprise MCP tunnel to the inventory system has been revoked, and requests now fail. The on-call developer wants to deploy a new CA and looks for a special recovery routine.

A revoked CA is handled with the ordinary replacement procedure for whatever was supplied at deployment (no certificate, a CA and key, or a server certificate), adjusted in three ways:

1. If a connect token leaked, deploy the new token before anything else, following the steps for responding to a leaked token.
2. Leave out the step that revokes the old CA.
3. If the procedure involved a setup token, clean it up as usual: an Owner revokes it, and on Helm you delete the `tunnel-setup` Secret.

When the retailer's procedure uses a setup token, the developer still needs an Owner at the end, even though no CA is left to revoke.